**Which beta headers do I need to attach an MCP server halfway through a conversation?**

Two of them. On the Claude Messages API, adding an MCP connector server mid-conversation is a beta feature that needs `inline-tools-2026-09-15` plus one `mcp-client` header: either `mcp-client-2026-09-15` or `mcp-client-2026-11-21`. Pick a single `mcp-client` version and don't send both. Also confirm that the platform you call Claude through accepts the one you picked.

In the Python SDK, the headers go in the `betas` argument of `client.beta.messages.create`:

```python
betas=["inline-tools-2026-09-15", "mcp-client-2026-09-15"]
```

The `inline-tools-2026-09-15` header is what lets a `tool_addition` block in a `role: "system"` message carry a full tool definition, which is how the server's toolset gets introduced.